**Q: I saw something called Moneytree in the Claude marketplace. What is it?**

Moneytree is a plugin listed in the Claude marketplace at claude.com/marketplace/plugins/moneytree. Its tagline is "Explore your financial data through conversation". The idea, as the listing puts it, is that connecting Moneytree to Claude brings all of your finances into one place. Once they are there, you explore them by asking. In other words, conversation with Claude is the way you get at the financial data. The listing carries an "Add to Claude" button.